**`POST /domains` and the 500-entry cap in Claude Tag**

`POST /domains` adds an allow or block entry to a Bundle in the Claude Tag API, which is in beta for Claude Enterprise organizations only. It works until the Bundle holds 500 domain entries. Entries that people added count toward that total along with those created through the API. For example, a Bundle with 120 entries added by people has room for 380 more. Once the Bundle is full, a further add request returns `400` with the error code `domain_limit_exceeded`.